A team that wants to call Claude Mythos 5.1 (`claude-mythos-5-1`) has to be verified first, since the model is closed to unverified organizations. Requesting access means submitting an application, and the place to send it depends on the use case: the organization picks whichever Anthropic verification program covers what it plans to do. One such program is named the Cyber Verification Program.